Claude Models on Google Cloud comes in two offerings, Google managed and Anthropic managed, and Claude Haiku 4.5 has a separate model ID in each. The Google managed ID joins the date to the name with an `@` sign, and the Anthropic managed ID joins it with a hyphen.

```
Google managed:    claude-haiku-4-5@20251001
Anthropic managed: claude-haiku-4-5-20251001
```